Routing, retries and context assembly all shape how an agent system performs, so the eval should exercise them by going through the application's real entry point. The runner described in the Baseline step of Anthropic's single-agent-loop-kit does that, and it logs several values per task: whether it passed or what it scored, wall-clock latency, tokens in and out, how many model calls were made, and the agents that ran, stored as `by_agent` for the later check on subagent chains.